**Am I right that designing a Claude Code routine is just a matter of picking what sets it off?**

That covers only one of three decisions. The Code with Claude session on building a proactive agent workflow with Claude Code names the trigger, the context and the steering as the decisions behind any routine. Choosing what sets the routine off is the trigger decision, and context and steering are listed alongside it. A routine, as the session's description presents it, makes Claude Code a proactive teammate that reads a repository and opens a pull request before the developer has opened their laptop. The description tells attendees that they will "learn the trigger, context, and steering decisions behind any routine" and will see one built end to end.